**I thought the Compliance API had one shared rate limit. My other calls go through, so why does the Security posture results endpoint return 429?**

Two limits apply to `GET /v1/compliance/organizations/{organization_id}/security_posture`. One is the rate limit shared across the Compliance API, and the other is a lower limit that belongs to this endpoint. Using up either one produces a 429 with an `error.type` of `rate_limit_error`, so you can hit the endpoint's own limit without exhausting the shared one.

Read `error.message` to learn which of the two limits you used up. In both cases, wait for the time given in `retry-after` before sending the request again.